**Q: I assumed Anthropic handles all the safety on its end. If my app for teenagers just calls Anthropic's API, do I really need to build anything extra?**

You do. Under Anthropic's guidelines for organizations serving minors, an organization whose product serves minors should implement additional safety features tailored to its own use case. The reasoning is that your organization is best situated to understand the specific ways your end users may interact with a product that incorporates Anthropic's services. You know what your app does and how teenagers use it, so the extra safety features should be shaped around that. Anthropic may offer technical measures of its own, but they are not infallible and are meant to be used alongside your safety features.